**Q: How do I get Vite to produce one HTML file for my MCP App's UI?**

Add the `viteSingleFile` plugin in `vite.config.ts` and point the build at your HTML page:

```typescript
import { defineConfig } from "vite";
import { viteSingleFile } from "vite-plugin-singlefile";

export default defineConfig({
  plugins: [viteSingleFile()],
  build: {
    outDir: "dist",
    rollupOptions: {
      input: "mcp-app.html",
    },
  },
});
```

`defineConfig` comes from `vite`, and `viteSingleFile` comes from `vite-plugin-singlefile`. The `rollupOptions.input` value names `mcp-app.html` as the entry, and `outDir` sends the result to `dist`. Your MCP server can then serve `dist/mcp-app.html` as the UI resource. Bundling this way is optional, and it is one answer to the deny-by-default CSP (Content Security Policy) of the iframe that renders MCP Apps. The other is configuring CSP.